# What web tools, code execution, and token usage leave in Claude for M365 traces

An organization that sends Claude for M365 telemetry to its own OpenTelemetry collector receives spans for the tools Claude runs in Excel, PowerPoint, Word, and Outlook. Custom collectors are available to Claude Enterprise organizations and to direct-provider deployments on Amazon Bedrock, Google Cloud Vertex AI, Microsoft Foundry, or an LLM gateway.

The two web tools record a summary as their output. A web search reports how many results came back, along with the API's error code or `ok`. A web fetch, which runs only with a Claude account sign-in, reports that code, the host of the address, and how many characters long the page's data was. For a PDF, the number measures the base64 text. The search results and the text of the page are absent from both outputs.

The code execution tool is recorded more fully. The code Claude runs is the tool's input, and whatever it prints is the tool's output, each up to the attribute size cap. If the code fetches an address, that address can appear in the input or in the output, and the fetch can have a tool span of its own.

When an administrator-managed settings document delivers the collector, tool inputs are sent only if the administrator selected that content category. Tool outputs need their own category selected and traces turned on.

Metrics follow a different route. The `office_agent.*` counter namespace goes to Anthropic only, never to a custom collector. A single counter has a counterpart in spans: token usage, recorded as the `office_agent.token.usage` span event.